When several credentials for the Claude API are available to one process, the Anthropic SDK picks the highest-ranked source that supplies one. Values passed to the client constructor rank first. `ANTHROPIC_API_KEY` or `ANTHROPIC_AUTH_TOKEN` comes second, and a profile named explicitly in `ANTHROPIC_PROFILE` comes third. Fourth are the Workload Identity Federation environment variables, which configure an exchange of identity-provider tokens for Anthropic tokens. The implicit active profile is fifth. This five-tier ranking is called credential precedence.